**What is `ANTHROPIC_ENVIRONMENT_KEY`? A coworker's Claude Managed Agents worker script reads it, and I only have the `env_...` ID.**

It holds the environment key, the credential a worker uses for a self-hosted environment. The `env_...` value only identifies the environment; the key is a separate item. Open the Console, go to that environment's page and generate it there. The result has the form `sk-ant-oat01-...`.

Export it as `ANTHROPIC_ENVIRONMENT_KEY` where the worker runs. A Python SDK worker reads it and uses it as the client's auth token:

```python
import os
from anthropic import AsyncAnthropic

environment_key = os.environ["ANTHROPIC_ENVIRONMENT_KEY"]
client = AsyncAnthropic(auth_token=environment_key)
```

The same value is also passed to `EnvironmentWorker` as `environment_key`.